**How an item ends up under-ordered forever**

When a product is out of stock, it records no sales even though customers may still have wanted it. Counting those empty days as a lack of demand lowers its apparent selling rate and leaves the item permanently under-ordered. The fix is to leave such stockout stretches out of the baseline when they can be spotted, along with other one-time distortions like a returned batch or a lone wholesale order. Anthropic's Small Business plugin gives Claude this instruction in its inventory-planner skill.